Skipping an install because it is stopped, or because another install runs on the same cluster or host, leaves a gap when auditing the certificate authorities (CAs) of a Claude Enterprise MCP tunnel. Every install counts and is handled individually. On Docker Compose, the administrator works from that install's deployment directory, while on Helm the install's own name and cluster context are used. For each one, the administrator prints the CA fingerprint, and together those fingerprints form the list of CAs in use.